During a rollout, engineering manager Wei wants a weekly count of people who linked themselves to the company's self-hosted code server and people who unlinked. Polling the team in chat gives patchy answers.

Two activity types in the Compliance API cover this. `ghe_user_connected` (a `GheUserConnected` object) records a user connecting to a GitHub Enterprise (GHE) instance, and `ghe_user_disconnected` (a `GheUserDisconnected` object) records a user disconnecting from one.

```
GET /v1/compliance/activities?activity_types[]=ghe_user_connected&activity_types[]=ghe_user_disconnected
```

Each entry includes an `actor`. In these two types, `ghe_configuration_id`, the ID of the GHE configuration, is optional and can be null. If Wei's report groups entries by configuration, it needs a separate bucket for entries without that ID; otherwise it may crash or drop them from the totals.